A listing in Claude's connector directory that shows the label **Auto-connect** has been marked as supporting automatic connection of an organization's users, without an OAuth consent screen for each one. For connector developers, the feature behind the label is Enterprise Managed Auth, offered on Claude Team and Enterprise plans. "Auto-connect" and "Enterprise Managed Auth" refer to the same feature, and Anthropic applies the mark to Verified listings only.